Marisol finishes a set of Evidence questions on her lunch break from a paralegal job and wonders whether she has to write the score down somewhere for her study schedule to notice it. She uses the law-student plugin from Anthropic's claude-for-legal GitHub repository, and there the recording is built in. The plugin's study-plan skill keeps the plan in a file called `study-plan.yaml`, which contains a list named `session_history`. After each session, the skill that ran it (bar-prep-questions, flashcards, drill or irac) appends an entry to that list.

A new plan starts with the list empty:

```yaml
session_history: []  # appended by bar-prep, flashcards, drill, irac as sessions complete
```

The study-plan skill adapts the plan from this history, so Marisol's Evidence result becomes input for the next adjustment of her subject priorities and daily schedule.